**Q: When I spawn an agent to check my main agent's work, I assume I can skip explaining the design reasoning behind it. True?**

True. As Anthropic's article "Building multi-agent systems: When and how to use them" describes it, the verifier does not need to understand why the artifact was built as it was. It only needs to determine whether the artifact meets the specified criteria. The main agent completes a unit of work and, before proceeding, spawns the verification subagent with three things: the artifact to verify, clear success criteria, and tools to perform verification.